**Recoloring added and removed code in Claude Code diffs**

Diffs in Claude Code file edits and reviews are colored at two levels, the whole line and the words inside it. To change the highlight on individual words, a custom theme overrides `diffAddedWord` for added lines and `diffRemovedWord` for removed lines. To change the background of the full line, it overrides `diffAdded` or `diffRemoved`. This theme file in `~/.claude/themes/` alters the word level only:

```json
{
  "name": "Word diffs",
  "overrides": {
    "diffAddedWord": "rgb(34,197,94)",
    "diffRemovedWord": "rgb(239,68,68)"
  }
}
```